**Which exposed credentials trigger the full MCP tunnel compromise response?**

*A backup from our Claude Enterprise MCP tunnel install was readable by the wrong people. I assume revoking a token always covers it?*

Not always. The full compromise response, which shuts the tunnel down and replaces it, applies if any of these could have been exposed:

- Both a connect token and a setup token
- The private key of your certificate authority (CA) or of your server certificate
- The `mcp-tunnel` Secret or the `data/` directory, which can hold that private key

Possible exposure is enough to trigger it. If the backup included the `mcp-tunnel` Secret or the `data/` directory, treat the tunnel as compromised and start the full response.